**I recorded a nice demo GIF of my MCP App, plus separate phone-sized shots. Will those work for the directory listing?**

The GIF won't, and the phone shots aren't needed. An MCP App is a remote MCP server that surfaces interactive UI, and its listing in the Claude Connectors Directory has a screenshot carousel. Video and GIF aren't accepted. One batch of images covers all surfaces, so no separate mobile assets are required.

Prepare 3–5 PNG images, each at least 1000px wide, in any aspect ratio. Crop every image to the app response only, leaving the prompt out of the picture. You then provide the prompt text separately for each screenshot.